**Q: How would a Zoom bot on Linux keep an eye on call quality throughout a meeting?**

By polling. Scenario 4 of the Zoom plugin's Meeting SDK Linux guide is a Monitoring & Quality Bot, whose goal is to watch meeting quality metrics and raise alerts on issues. It obtains the info object from `meeting_service->GetMeetingInfo()` and registers a GLib timeout that fires every 10 seconds. The callback returns `TRUE` so that polling continues:

```cpp
auto* meeting_info = meeting_service->GetMeetingInfo();

gboolean check_quality(gpointer data) {
    // read audio and video statistics from meeting_info
    return TRUE;  // Continue polling
}

g_timeout_add_seconds(10, check_quality, nullptr);
```